To learn which files pushed a branch past the ultrareview size limits in Claude Code, read the refusal itself. Since v2.1.216 it names the biggest contributors of changed lines, the total diff size, and the limits that apply, for example 500 files and 8,000 lines; earlier versions printed raw diff statistics only. Identical limits govern pull requests, where the text reports the PR's file and line counts and opens with `PR #<N> is too large for ultrareview`. For a branch diff, the opening words are `Diff is too large for ultrareview`.